"How much did we bring in, how much did we give back, and is anything shifting in how people buy?" Hannah, a part-time finance analyst for a software startup, has to answer those three questions before a board meeting, and the records are in the company's Paddle account.

The Paddle plugin on the Claude marketplace addresses this kind of work. Its listing says that an agent connected to the Paddle MCP server can "generate reports and analyze revenue, refunds, and transaction patterns." The Paddle MCP server is a remote, hosted server that the agent reaches over HTTPS, and the plugin can read Paddle account data.

Her questions line up with the three subjects that the listing names: money brought in is revenue, money given back is refunds, and shifts in buying are transaction patterns. Report generation, also on the listing, covers the written summary for the board.